**Q: Is there a way to use NodeZero from Claude?**

Yes. Horizon3 NodeZero is a plugin listed in the Claude marketplace at claude.com/marketplace/plugins/horizon3-nodezero. Its tagline reads "Run NodeZero pentests, analyze exploits & verify fixes," where "pentests" is short for penetration tests. The listing page carries an "Add to Claude" button, which is how the plugin is installed; the button opens in a new tab. The three parts of the tagline match what the listing describes: launching NodeZero's autonomous pentests, analyzing results and exploit context, and checking that fixes worked.